### Non-adaptive thinking on Claude Haiku 5.5

*Our support bot runs on Claude Haiku 5.5 and doesn't use adaptive thinking. I set `prefix_mismatch_behavior: "drop_block"`, so stale thinking blocks after compaction are handled for me, right?*

Not with that configuration. On Claude Haiku 5.5, and equally on Claude Sonnet 5.5, `"drop_block"` (which needs the `thinking-binding-controls-2026-08-01` beta header) works only when the request uses `thinking: {"type": "adaptive"}`. Under any other thinking setting on those two models, the cleanup is your application's job. When you put recent turns back after the `compaction` block that threshold compaction (beta) returns, remove the `thinking` and `redacted_thinking` blocks from the assistant turn, and drop the turn if nothing remains in it.